**I'm new to this. I want Claude to drive a desktop from a Python script. Is the computer tool all I need to declare, or do people usually add others?**

The computer use toolset can be declared with other tools, and Claude typically uses two companions with it: the text editor tool and the bash tool. You list all three in the same `tools` array. Here is a complete request in the Python SDK, using Claude Opus 5.6:

```python
client = anthropic.Anthropic()

response = client.messages.create(
    model="claude-opus-5-6",
    max_tokens=1024,
    tools=[
        {"type": "computer_toolset_20260801"},
        {"type": "text_editor_20250728", "name": "str_replace_based_edit_tool"},
        {"type": "bash_20250124", "name": "bash"},
    ],
    messages=[{"role": "user", "content": "Save a picture of a cat to my desktop."}],
)
print(response)
```

Notice that the computer toolset entry here has only a `type`, while the editor and bash entries each include a `name`. The extra tools are optional, and this request needs no beta header.